**Finding waiting calls when a client is webhook-driven**

To discover tool calls that need an answer in a Claude Managed Agents session created with `async_tools={"type": "enabled"}`, webhooks alone are not enough. There are two ways to fill the gap. One is holding the session's event stream open; the other is listing events for `running` sessions as well. The extra work is needed because a session with remaining work to do does not go idle, so `session.status_idled` may never be delivered for the pending call.